The `thinking-token-count-2026-05-13` beta header streams reasoning-token estimates on the Claude API under conditions that depend on the model and on `display`, the setting for what thinking blocks show.

| Model | `display` values that get estimates |
| --- | --- |
| Claude Opus 5.6, Claude Sonnet 5.6 | Any value, `"summarized"` included |
| Other models | Any value except `"summarized"` |

The estimates appear in the `estimated_tokens` field of `thinking_delta` events.